**Q: Is there a way to stop Claude Code from fetching web pages? I want that tool gone from my runs.**

Yes. Claude Code 2.1.285, released on September 29, 2026, added an environment variable for this: `CLAUDE_CODE_DISABLE_WEB_FETCH`. It turns off WebFetch, the Claude Code tool that retrieves web content. Because it is an environment variable, you set it in the environment that Claude Code runs in.

Since the variable arrived in 2.1.285, confirm that your installation is that version or later before you rely on it:

```
claude --version
```

The exact name matters, so copy it as `CLAUDE_CODE_DISABLE_WEB_FETCH`, with an underscore between `WEB` and `FETCH`.